At a large logistics company, a training coordinator notices something odd. On her personal Pro account she can start a Claude presentation from a template, but the option is missing from her work account.

The default differs by plan. Under Anthropic's announcement of September 16, 2026, the Claude Design, Slides, and Docs templates are in beta on paid plans. They are on by default for Pro, Max, Ultra, and Team, which explains her personal account. On Enterprise, the plan her employer uses, they are off until an Owner turns each one on. Her next step is to ask an Owner of the company's Enterprise account to turn on Slides. Because each template is turned on separately, she should also name Design or Docs in her request if she wants those too.